"If next week goes badly, can we go back?" the release manager at a veterinary clinic chain asks before its appointment agents move from self-hosted Claude Managed Agents 0.18.0 to 0.20.0. The answer depends on two features that make leaving 0.20.0 hard.

The first is dynamic workflows, which are on by default in 0.20.0. Once one workflow has run, the only rollback is to restore a backup, and that discards everything written since the backup. The second is `skills.store`, which keeps skills in a bucket. After servers have run with it, 0.18.0 and earlier don't start on that database.

For the trial week, the team sets `workflows.enabled` to `false` in the new release's settings and leaves `skills.store` unused. Both can wait until the clinic chain is sure that it will keep 0.20.0.